`claude-for-financial-advisors:research-read` is the subagent that reads a connected research platform, such as Capital Group's, for the `/pre-meeting` skill in Anthropic's Claude for Financial Advisors plugin. The entries it returns become the research block of the client meeting prep doc. The skill instructs Claude to place them in the order the topics were searched and to leave the subagent's wording, citations and links unchanged. Summarizing, merging, rewording or adding to the entries is ruled out, and Claude is also told to add no "not a recommendation" line.